The "full lifecycle" in the Zoom plugin's React Native Video SDK version-drift guide is the ordered sequence that a developer re-tests on an upgrade. Step 3 of the guide's five-step upgrade checklist writes it this way:

```
init -> join -> media/helper calls -> leave -> cleanup
```

Initialization comes first and joining second. Media and helper calls follow, then leaving, and cleanup is the final stage. The guide is part of the Video SDK skill in the Zoom plugin, a partner-built Claude plugin kept in Anthropic's knowledge-work-plugins GitHub repository.